**Who can configure Claude in Slack programmatically?**

A developer who wants a script to give each Slack channel its own instructions for Claude, or to turn Claude on only in approved channels, should first confirm the organization type. Being a Claude Enterprise organization is a requirement for this kind of automation. The interface that performs it is the Claude Tag API, a beta for managing Claude Tag (Claude answering mentions in Slack threads), and it is offered to Enterprise organizations alone.